**Should I shut everything down before doing the special-case upgrade prep?**

*I've always stopped the old version first, then edited configs in place. Same approach for self-hosted Claude Managed Agents?*

No, the default is the reverse on both counts. Some setups of self-hosted Claude Managed Agents need extra work when you upgrade, such as deployments with a custom sandbox image or a separate database role for migrations. Do that extra work while the old release is still running, and make your settings changes only in the new release's files, leaving the old release's files as they are. The exception is a special case whose instructions explicitly say otherwise, so read the steps for your particular setup before you start.